Cross Account Access is the IAM-role method of authenticating Zoom Video SDK BYOS (Bring Your Own Storage) to your Amazon S3 bucket. The BYOS guide in the partner-built Zoom plugin of Anthropic's knowledge-work-plugins repository recommends using it over AWS access keys when possible. The guide also advises setting the External ID to your Zoom account ID, which prevents the confused deputy problem. That value goes in the condition of the role's trust relationship:

```json
"Condition": {
  "StringEquals": {
    "sts:ExternalId": "YOUR_ZOOM_ACCOUNT_ID"
  }
}
```